**Placing and typing registry values for Claude Desktop on 3P**

A setting nested in a subkey below the Windows policy key is invisible to Claude Desktop on third-party (3P), which reads no subkeys at all. Values have to sit immediately under the policy key, for example `HKLM\SOFTWARE\Policies\Claude`. For boolean and integer keys the app will take a `REG_DWORD` and interpret it as a decimal number. The general recommendation for writing values is the string type, `REG_SZ`.